# Certificate revocation errors when installing Claude Code on Windows

A revocation check is a lookup that asks whether a server's TLS certificate has been withdrawn. When you install Claude Code on Windows with curl, two error codes point at that lookup: `CRYPT_E_NO_REVOCATION_CHECK (0x80092012)` and `CRYPT_E_REVOCATION_OFFLINE (0x80092013)`. In both cases curl did reach the server, but your network blocks the revocation lookup, a common situation behind corporate firewalls.

## Relaxing the check

When the command that failed is the `curl` call that downloads `install.cmd`, open a Command Prompt and run it again with `--ssl-revoke-best-effort` added:

```batch
curl --ssl-revoke-best-effort -fsSL https://claude.ai/install.cmd -o install.cmd && install.cmd && del install.cmd
```

Only the command you type needs the flag. If the downloads that the script makes on its own run into the same two errors, the script retries them with best-effort revocation checking automatically.

Best-effort mode does not switch revocation checking off. It tolerates a revocation server that can't be reached, and it still rejects any certificate known to be revoked. Browsers handle revocation the same way.

## Avoiding curl's check altogether

Two other installers sidestep the problem. The PowerShell installer downloads through .NET, which doesn't fail when the revocation server is unreachable. Run it from PowerShell:

```powershell
irm https://claude.ai/install.ps1 | iex
```

Installing with winget avoids curl entirely:

```powershell
winget install Anthropic.ClaudeCode
```